**`delivery.url` must be `https` (MCP Events)**

`delivery.url` is the callback URL that a client passes to `events/subscribe` when it registers a webhook under the MCP Events extension (SEP-3415, created 2026-10-05). It MUST use the `https://` scheme. A server that receives a subscribe request with any other scheme MUST reject it with `InvalidParams`. The stated reason is that event payloads, and the `delivery.secret` sent in the subscribe request, would otherwise transit in cleartext.